A wedding-planning site shows a blank panel for a long time while Claude prepares a full-day schedule for its `save_schedule` tool. The backend has a Python service and a TypeScript service, both on the Claude Tool Runner (beta) with streaming on.

The API buffers each tool parameter by default; eager input streaming sends fragments as they are generated. In Python, the decorator passes the setting through:

```python
@beta_tool(eager_input_streaming=True)
```

In TypeScript, `betaZodTool()` and `betaTool()` accept it as an option from `@anthropic-ai/sdk` 0.136.0 onward. A project on an older version spreads the tool and adds the field:

```ts
const tool = { ...betaZodTool({...}), eager_input_streaming: true }
```

The API then no longer validates that input. `betaZodTool` and a typed `@beta_tool` function check it themselves, while a `betaTool()` tool must validate inside `run`.